**Which part of the Modernization Brief should I hand to approvers who aren't technical?**

Give them the Business Walkthroughs, which the code-modernization plugin's modernize-brief command identifies as the part non-technical approvers read. For each persona flow listed under `flows` in `topology.json`, it has a short table with the persona, what happens in business language, which legacy modules implement it, and which phase replaces each of those modules.

If `topology.json` has no flows, the command tells Claude to derive 2–3 from the system's entry points. Those derived walkthroughs are marked as needing confirmation from an SME, a subject-matter expert.